A junior C++ developer at a fitness company is adding live classes to a Windows app. He keeps searching for a way to create the object that controls the microphone, and he cannot work out what to pass to it.

He does not need to create it. The "SDK Architecture Pattern" guide for the Windows Video SDK, part of the partner-built Zoom plugin in anthropics/knowledge-work-plugins, describes the Zoom Video SDK as a tree of singleton objects, one instance per feature. Its key insight reads: "You don't construct these objects. You navigate to them."

The root singleton of the tree comes from one call, and other objects are reached from it:

```cpp
IZoomVideoSDK* sdk = CreateZoomVideoSDKObj();
IZoomVideoSDKAudioHelper* audioHelper = sdk->getAudioHelper();
```

Starting from `sdk`, he navigates down to helpers, the session, users, and each user's canvas or pipe.